`error.details.error_code` is a field that some Compliance API error responses carry to separate failures that have the same HTTP status code and the same `error.type`. One value is `api_key_not_restricted_to_organization`, which arrives on a 400 of type `invalid_request_error`. Not every response includes the field. For the few look-alike responses that come without an error code, the message text is what distinguishes them.